*Help me with vocabulary, I'm new here. In Claude Managed Agents with async tools, where does a "turn" actually end? I pictured one message in, one reply out.*

That picture breaks with async tools, part of the Managed Agents beta (header `managed-agents-2026-04-01`). Open scripts set the boundary: a turn lasts until no script is open, unless a stop ends it first.

Suppose the agent starts a long script and you send two more messages while it's open. When the agent reads them, they continue the turn already in progress, so three messages belong to one turn. The limits that apply to a turn keep counting across all three, with no reset at each message.